**Q: When I send a PDF to Claude through the API, does it look at the pages or just read the text layer? I work in financial services, and our decks are mostly charts.**

It does both. Claude's PDF support feature uses extracted text and vision when processing a PDF document, so the visual elements are processed along with the words. That combination suits chart-heavy material such as slide decks, which are a critical source of information in many domains, financial services included. In the Claude Cookbook recipe on charts and slide decks (March 3, 2024), whose code uses `claude-sonnet-5-5`, Claude receives Twilio's Q4 2023 earnings deck as a PDF and answers that fiscal year 2023 revenue grew 9% year over year.